The self-service deflection rate covers what happens before ticket routing begins. It is the percentage of potential support tickets that self-service options resolve before they enter the routing system, whether that system uses Claude or no LLM at all. A higher rate indicates effective pre-routing triage. Aim for 20–30 percent; top performers achieve 40 percent or higher.